**`mcp_oauth_validate` came back "unknown". Is the credential dead?**

That status doesn't say so. When Claude Managed Agents (beta) validates an `mcp_oauth` vault credential through `mcp_oauth_validate`, a top-level `status` of `unknown` signals a transient error: a 5xx, a 429, or a network failure. Wait, then retry.

The status that points to a lost authorization is `invalid`. It means the grant is gone or the OAuth server rejected the refresh with a 4xx, and the fix is to prompt the end user to re-authorize. The third value, `valid`, means that the token works and nothing needs doing. Notice that a 429 is classed as `unknown`, so rate limiting leads to a retry and not to a new sign-in.